**A sample expects an API key, but your access is through Google Cloud**

You found a streaming example that builds the Claude API client and looks for an API key. Only its import and constructor have to go; in Python, import and instantiate the beta client `AnthropicGoogleCloud` in their place. If the example is a cURL command, it needs three edits: point it at the project-scoped `claude.googleapis.com` base URL, include the workspace ID in that URL, and replace `x-api-key` with a Bearer header holding a Google access token. Either route makes it run on Claude Models on Google Cloud (Anthropic managed).